**Q: My grader produces a separate score for every response from Claude. How do I get one number for the prompt as a whole?**

Average the scores. In the prompt evaluation workflow taught in the Claude Academy course "Claude with Google Cloud's Vertex AI", a grader scores each question-answer pair, typically from 1 to 10. After all responses have been scored, their average is the objective measurement of the prompt's performance. In the course's example, three responses score 10, 4 and 9, and they average to 7.66. The average for your first draft is the baseline score, which you compare with the averages of later prompt versions to see which one performs better.